**Q: Autocomplete isn't helping. What do I import to define a GitHub repository resource for Claude Managed Agents in the Anthropic Java SDK?**

Import `BetaManagedAgentsGitHubRepositoryResourceParams` from the package `com.anthropic.models.beta.sessions`. It describes a GitHub repository that gets mounted into a Managed Agents session as a session resource. You construct it with a builder, which takes three setters: `.url(...)`, `.mountPath(...)` and `.authorizationToken(...)`.

```java
import com.anthropic.models.beta.sessions.BetaManagedAgentsGitHubRepositoryResourceParams;

var repo = BetaManagedAgentsGitHubRepositoryResourceParams.builder()
    .url("https://github.com/org/repo")
    .mountPath("/workspace/repo")
    .authorizationToken("ghp_your_github_token")
    .build();
```

Hand the built object to `.addResource(...)` on `SessionCreateParams.builder()` when you create the session with `client.beta().sessions().create(...)`. Managed Agents sits under the client's `beta()` namespace.